**Q: Which models in Claude Code accept `xhigh` effort?**

Fable models, Opus 4.7 and later, Sonnet 5 and later, and Haiku 5.5 accept it. An effort level controls how much the model reasons before responding, and Claude Code offers these levels per model:

| Model | Effort levels |
| :- | :- |
| Fable models | `low`, `medium`, `high`, `xhigh`, `max` |
| Opus 4.7 and later, Sonnet 5 and later, Haiku 5.5 | `low`, `medium`, `high`, `xhigh`, `max` |
| Opus 4.6, Sonnet 4.6 | `low`, `medium`, `high`, `max` |

Opus 4.6 and Sonnet 4.6 have four levels, including `max`, but they lack `xhigh`. Any model outside this table, such as Haiku 4.5, doesn't support effort at all.